A parcel-locker company's support bot handles English on `claude-sonnet-4-6` through Microsoft Foundry. Before adding Portuguese and German, the developer wonders whether this calls for a newer model, another cloud, or a preview program.

Claude Platform's multilingual support has stable status and covers the current setup. Supported models include `claude-fable-5-2`, `claude-mythos-5-2`, `claude-opus-5-6`, `claude-sonnet-5-6` and `claude-haiku-5-5`, along with earlier ones such as `claude-sonnet-4-6`, `claude-haiku-4-5-20251001` and `claude-opus-4-5-20251101`.

It is stable on these platforms:

- Claude API
- Amazon Bedrock
- Amazon Bedrock (bedrock-runtime)
- Claude Platform on AWS
- Claude Models on Google Cloud (Anthropic managed)
- Claude Models on Google Cloud (Google managed)
- Microsoft Foundry

In the Messages API the capability is always on. The developer's work is to state the response language in the system prompt and test each new language, since performance varies by language.